**So I get a list of thinly supported elements from /claim-chart. What am I supposed to do with it, and does it matter which side I'm on?**

It matters, because the claim-chart skill in Anthropic's claude-for-legal repository frames the gap list by posture. For a plaintiff, thin elements defeat the complaint's plausibility under Iqbal/Twombly, the opposition to a motion for summary judgment (MSJ), or the case at trial, so the skill says to close them before the next motion. For a defendant, they are targets for an MSJ and a directed-verdict motion, since the plaintiff has to prove each element and a gap is a defense. Before discovery, they set priorities: the depositions, document requests and interrogatories that turn a gap into `supported` or confirm `none`.